A person can attach a Claude Tag Bundle to the Slack defaults by hand and succeed, then be refused when attaching the same Bundle to a workspace, channel, or group direct message. That split comes from Claude Tag read-only mode, which also refuses detaching the Bundle from those three places or deleting it while it's attached to one. Other locations stay open for attaching and detaching. The limits skip the on-call Bundle and a channel's own Bundle. Only Claude Enterprise organizations can use the beta Claude Tag API.